Three Mythos versions, Claude Mythos 5.2, Claude Mythos 5.1 and Claude Mythos 5, can summarize a conversation on request on both Google Cloud offerings and on Microsoft Foundry (hosted on Anthropic). A fourth Mythos model has this Messages API beta, on-demand compaction (`compact-2026-09-04`), on the Claude API but is absent from those three lists and from the Microsoft Foundry (hosted on Azure) list, which has no Mythos model at all. The missing model is Claude Mythos Preview.